Managed Agents is the API listed as supporting webhooks on Claude Platform. A webhook tells an application about a major state change, for example a session moving to `running`, so that the application does not have to poll. Model coverage within the Managed Agents API is all models. The status is uniform across them: webhooks are in beta on every model.